The SDK tool runner (beta), which automates the loop of calling Claude and executing tools, is recommended over a hand-written loop. Treat it as the default for any custom-tool agent on the Claude Messages API. Three needs point to the manual agentic loop instead, where your own code drives each step: human-in-the-loop approval, custom logging, and conditional execution.